The PubMatic MCP (Model Context Protocol) connector for Claude includes fee transparency and campaign and media-buy management among its capabilities for Buyer or Activate Advertiser accounts. Fee transparency here means advertiser fee transparency. Campaign and media-buy management lets these users create, update, and monitor Activate media buys and set up brand lift studies. Both capabilities depend on the PubMatic account type, because the connector shows only the tools that the authenticated account is entitled to.